**Q: If a Security posture activity from the Compliance API Activity Feed surfaces hours after the person attested, my "last 10 minutes" alert rule won't match it. Is there a better timestamp to key on?**

Yes: the time your integration stored the activity. Anthropic's "Detect changes in Security posture" page describes alerting on that time rather than on `created_at`.

The two clocks can differ. On an `org_security_control_attestation_updated` activity with the action `attested`, `created_at` is when the person attested. The activity can become queryable later than the feed's usual 1-minute indexing lag, so a 4-hour or daily 15-day re-read may store it with a `created_at` that is well in the past. A short window measured on `created_at` skips that activity, while one measured on storage time includes it.